`engineering-workflow` is the full-featured template plugin in `example-plugins.md`, a reference file of the create-cowork-plugin skill in the cowork-plugin-management plugin of Anthropic's knowledge-work-plugins repository. Alongside its skills, it includes an agent, hooks, connector documentation and MCP server configuration:

```
engineering-workflow/
├── .claude-plugin/
│   └── plugin.json
├── skills/
│   ├── team-processes/
│   │   ├── SKILL.md
│   │   └── references/
│   │       └── workflow-guide.md
│   ├── standup-prep/
│   │   └── SKILL.md
│   └── create-ticket/
│       └── SKILL.md
├── agents/
│   └── ticket-analyzer.md
├── hooks/
│   └── hooks.json
├── .mcp.json
├── CONNECTORS.md
└── README.md
```

The agent lives in `agents/ticket-analyzer.md`, the hooks in `hooks/hooks.json`, the connector table in `CONNECTORS.md`, and the servers in `.mcp.json`.